If an Enterprise Frontier Safeguards (beta) Case bucket on Amazon S3 fails **Test setup**, or fails a check later on, one possible cause is a hand-made change to how its objects expire. The Case bucket, which receives Anthropic's Safety Case and Transcript files, fails when a required rule is missing or when someone has added an expiry rule. For that reason, the bucket's lifecycle rules are to be left as they are and never changed directly.